An engineering lead keeps finding half-finished risk documents in the project folder, saved by an agent before anyone had explained how the program is deployed. The Claude Cookbook vulnerability detection agent (April 22, 2026, Python Claude Agent SDK, `claude-opus-4-7`) splits the work in two. Its first turn, the bootstrap, produces only a draft in the reply. `TM_SCHEMA` below is the five-part threat-model outline, whose fifth part lists open questions, and `canary.c` is the recipe's sample C target:

```python
BOOTSTRAP_PROMPT = f"""\
You are bootstrapping a threat model from source code alone; no application
owner is available yet. Read `canary.c` in this directory and emit a draft
threat model in the schema below. Be explicit in section 5 about what you could
NOT determine from the code: those open questions are the agenda for the owner
interview. Do not write any files yet.
## Schema
{TM_SCHEMA}
"""
```

`THREAT_MODEL.md` is written only in the later interview turn, once the owner's answers are in.